**Q: New to this. If AI helped me make a report, does Claude Academy say anything about telling people?**

It does. Claude Academy, Anthropic's AI education offering, teaches learners how to ethically disclose AI use to colleagues, customers, and other stakeholders. That includes explicitly stating how AI was used in producing documents, analyses, or media, and doing so before sharing them with others. For a report, that means saying how AI contributed before sending it out. Anthropic's August 20, 2026 post places disclosure under its principle that safe and effective AI use extends far beyond the interactions someone has with AI.